Terraform's default destroy order puts an agent's deployments at risk in the Anthropic Terraform provider. By default the old agent is destroyed first, and destroying or replacing an agent permanently archives all of its deployments. An apply that adds a new agent, repoints the deployments at it and destroys or replaces the old agent still archives them. Nothing in the plan shows this. To keep the deployments, split the move into two applies and remove the old agent only in the second.